**`--bg` / `--background` in Claude Code**

The `--bg` flag, also written `--background`, starts a Claude Code session as a background agent and returns immediately. It prints the session ID along with commands for managing the session.

```bash
claude --bg "investigate the flaky test"
```

Before the session starts, Claude Code checks workspace trust for the directory. The flag can't be combined with `-p`/`--print`, the non-interactive mode that runs a query and exits.